Giving Claude the context of what was said, decided and promised in work conversations, without the user re-explaining anything, is the outcome TwinMind's Claude marketplace listing claims for its meeting memory app. The listing attributes this to a persistent memory of those conversations, and it presents that memory as what separates TwinMind from reactive AI tools.